A team starting an application on Claude Opus 4.8 should not open with Anthropic's general prompting techniques. The first step is to learn where Claude Opus 4.8 itself behaves differently, and the general techniques come after that. The same order holds for Claude Opus 5, Opus 5.5, Opus 5.6, Sonnet 5, Sonnet 5.5, Sonnet 5.6, Fable 5, Fable 5.1, Fable 5.2 and Haiku 5.5, because each of these models has its own model-specific prompting guide, with a title such as "Prompting Claude Opus 4.8."